Daniel manages purchasing for a textbook publisher. His editors want to license pictures and clips from inside Claude, and he needs to see which of the connector's functions touch rights, products, and downloads.

The tool list for the Getty Images MCP server, shown on its Claude marketplace page, includes five licensing-related tools:

```
license_image
license_video
get_available_download_sizes
get_rights_faq_answer
list_my_products
```

Still images and video each have their own licensing tool. These sit alongside the listing's described features of reviewing usage rights before downloading and licensing a file in one step after authenticating with a Getty Images account. Daniel should confirm that the publisher holds a Premium Access subscription or Editorial Subscription permission, because the listing requires one; questions go to the company's Getty Images representative.